**When allow lists in a multiagent session do not overlap**

Consider a Claude Managed Agents multiagent session whose agent sets `allowed_domains` to `example.com` for `web_fetch`, while a listed subagent allows only `example.co.uk`. The lists have nothing in common, so the subagent has no permitted host. It still has the tool, yet every call fails, and the tool's description tells the model so. The same holds for `web_search`. Each failed call returns the error `url_not_allowed`, and its text contains `no domain is permitted`. Managed Agents is in beta.